The error details of a scheduled run that created no session are found by fetching the deployment run, the step to take on a `deployment_run.failed` webhook in Claude Managed Agents (beta). For a run that did create a session, the fetched deployment run holds the session's identifier: `SessionID` in Go and C#, `sessionID` in PHP, `sessionId` in Java, otherwise `session_id`. That case is announced by `deployment_run.succeeded`, and subscribing to session events is the other way to track what the session does.